To get rid of a Claude batch before its 29-day retention period runs out, first check what state it is in. If processing has finished, deletion is allowed whenever the developer chooses. If requests are still being worked on, the order is cancel first and delete second, keeping in mind that a cancellation may not apply instantly. The delete step itself is this Message Batches API call:

```http
DELETE /v1/messages/batches/{batch_id}
```